Prophecy DataGPT, the Claude plugin from Prophecy, delivers every answer together with the workflow and the code behind it, according to the company, so a user can check any number. Prophecy also says that workflows which have been approved can be rerun on new data the same way every time, or they can be scheduled.